The last status message that a user sees from a Claude Fable 5.2 agent might say that the response was cut off, with no tool call after it. That can happen when a Messages API response is interrupted before it finishes. The message is itself a progress update, one of Claude's notes for the person watching, which the beta `thinking.display` value `"updates"` makes visible.